A biology flashcard app supplies the first words of Claude's answer, but the cards show only a stray letter. The opening phrase has vanished.

This is expected in the Claude Messages API. The opening is a prefill, meaning an `assistant` message placed last in `messages`. Claude Opus 4.5 continues that text, and the response's `text` value holds only the continuation. The application joins the two parts itself, as in this Python SDK code:

```python
import anthropic

prefill = "The answer is ("
message = anthropic.Anthropic().messages.create(
    model="claude-opus-4-5-20251101",
    max_tokens=1,
    messages=[
        {
            "role": "user",
            "content": "What is Latin for ant? (A) Apoidea, (B) Rhopalocera, (C) Formicidae",
        },
        {"role": "assistant", "content": prefill},
    ],
)
full_text = prefill + message.content[0].text
```

When `text` is `C`, the joined result reads `The answer is (C`. Prefills work only on non-retired Claude 4.5 and earlier models, and Claude Opus 4.5 is deprecated on Anthropic-operated platforms.